A backend developer at a home care agency can clone a private repository in a Claude Code cloud session, but every push is refused. The repository belongs to a GitHub organization that was never linked to the agency's Claude Enterprise account.

The agency uses the unified HIPAA configuration, the setting for organizations that handle protected health information under a Business Associate Agreement (BAA) with Anthropic. To let sessions push, the GitHub organization must be linked at **Organization settings > Git providers** (claude.ai/admin-settings/source-control) while GitHub is turned on under **Connectors**. Whoever makes the link must be an owner of that GitHub organization. The Claude GitHub App must also be installed there, with access to each repository that sessions push to. Pushes to public repositories are still refused, and the BAA doesn't cover data that leaves cloud sessions through GitHub.